A solo developer of a chess-coaching app upgrades to Claude Opus 5.5 on the Claude API and sets aside a week to rework conversation storage, having heard that edited histories lose reasoning. The app appends each new message and leaves its system prompt and tools alone.

Measurement comes before any rewrite. Preserved thinking checks every replayed `thinking` block against the `system` prompt, `tools` and messages that produced it, and integrations that change nothing already sent, even indirectly, never notice the check. The developer replays a slice of captured multi-turn conversations and looks at two things: whether thinking was sent back on most turns, and whether any blocks were dropped. With thinking replayed on most turns and nothing dropped, the harness needs no changes, and "no changes recommended" is a successful result to report plainly. Both conditions must hold, so the report states the slice's replayed-thinking coverage beside the zero drops.